**Is streamed thinking also in `event.delta.text`?**

*I assumed every `content_block_delta` in a Claude API stream puts its content in `.text`, so my TypeScript handler reads that field for everything. Is that right?*

No, the field depends on the delta type. A `content_block_delta` event delivers an increment of a content block, and `event.delta.type` says which kind. For a `text_delta`, read `event.delta.text`. For a `thinking_delta`, read `event.delta.thinking`. Switch on the type first:

```typescript
const stream = client.messages.stream({
  model: "claude-opus-5-6",
  max_tokens: 64000,
  thinking: { type: "adaptive", display: "summarized" },
  messages: [{ role: "user", content: "Analyze this problem" }],
});

for await (const event of stream) {
  if (event.type === "content_block_delta") {
    switch (event.delta.type) {
      case "thinking_delta":
        process.stdout.write(event.delta.thinking);
        break;
      case "text_delta":
        process.stdout.write(event.delta.text);
        break;
    }
  }
}
```

The request sets `display: "summarized"` because Claude Opus 5.6 returns empty thinking text by default.